**Q: I'm running parallel subagents on the Claude API. If one connection drops, won't the whole batch hang forever?**

The orchestration-mode example, a build-it-yourself session mode that fans tasks out to parallel subagents, handles this by bounding every subagent API call individually. Its Python code defines a 600-second limit and passes it on each streamed request:

```python
REQUEST_TIMEOUT_SECONDS = 600

with client.messages.stream(
    model="claude-opus-5-6",
    max_tokens=64000,
    messages=messages,
    timeout=REQUEST_TIMEOUT_SECONDS,
) as stream:
    response = stream.get_final_message()
```

With that bound in place, a dead connection hurts only the subagent that owned it, and the overall run doesn't stall waiting. The limit applies to each request. It is separate from `BASH_TIMEOUT_SECONDS`, the 60-second limit on shell commands that the subagents run.